A platform engineer at a publishing house, Devon, notices that Claude in the editorial Slack workspace uses a model nobody remembers choosing. He wants to know where each value was set, not only what it is.

The `anthropic_beta_claude_tag_slack_workspace` data source in the public-beta Anthropic Terraform provider answers this with its read-only `sources` block. It has one member per setting: `enabled`, `environment_id`, `guest_policy`, `instructions`, `model` and `reply_mode`. Each names the settings level, such as the workspace or the organization's Slack defaults, that the matching value in `settings` comes from. With `include_inherited = true`, `settings` holds what applies once those defaults are taken into account, and every member of `sources` names a level.

```hcl
data "anthropic_beta_claude_tag_slack_workspace" "editorial" {
  id                = var.workspace_id
  include_inherited = true
}

output "model_source" {
  value = data.anthropic_beta_claude_tag_slack_workspace.editorial.sources.model
}
```

Devon reads `sources.model` to see which level chose the model.